A note-taking product shows its login form to everyone who adds its connector in Claude, including people who are already logged in and people who clicked **Continue with Claude**.

Signing in with Claude (beta) calls for branching. After saving Claude's authorization request, the connector's authorization server takes the first case that fits:

1. The person is logged in to the product: skip to the permission screen, where they allow a client to access their account. Treating them as logged out is also allowed.
2. The request has `idp_hint=claude`: send the sign-in request to `auth.claude.com` right away, or show the optional Continue with Claude page first.
3. Otherwise: show the login page.

On the login page, the Claude button leads to the sign-in request, while any other login method leads to the permission screen.